# Design note: session status and background work in Claude Code

A host is a program that watches a non-interactive Claude Code session's status, for example a remote session list. It needs to know whether the end of a turn means Claude is waiting for input.

**Default behavior.** On Claude Code v2.1.269 or later, a non-interactive session keeps reporting a running status past turn end while background work such as a background agent or a workflow run is still live. The host therefore doesn't announce that Claude is waiting for input in the middle of the work. On earlier versions, `CLAUDE_CODE_BG_TASKS_REPORT_RUNNING=1` is needed to hold the running status.

**Opting out.** A host that wants an idle report at every turn end sets `CLAUDE_CODE_BG_TASKS_REPORT_RUNNING` to `0`. The session then reports idle even while background work is still running. The opt-out also requires v2.1.269 or later.

**Shell commands are an exception.** Background shell commands, such as a dev server, don't hold the running status. A host shouldn't read an idle report as proof that no shell command is alive.

**How a command reaches the background.** `CLAUDE_CODE_AUTO_BACKGROUND_TIMEOUT_MS` gives the number of milliseconds after which a foreground Bash or PowerShell command in the main conversation moves to the background, provided that moment comes sooner than the command's timeout. It is unset by default and its minimum is `2000`. This line moves a command after 30 seconds:

```bash
export CLAUDE_CODE_AUTO_BACKGROUND_TIMEOUT_MS="30000"
```

**A retired name.** `CLAUDE_CODE_AUTO_BACKGROUND_WORKER_CHECKIN_SECONDS` looks similar but was removed in v2.1.283. Host configurations should use `CLAUDE_CODE_WORKER_CHECKIN_SCHEDULE` instead.